Confidentiality level is an item in the intake interview that the matter-workspace skill runs for a new matter, in the ip-legal plugin of Anthropic's claude-for-legal repository. It takes one of three values: standard, heightened or clean-team. The skill notes that heightened prompts extra care in cross-matter settings and that clean-team is common in patent FTO (freedom-to-operate) work.